**My rescoring noise is only a point or two. Could regenerating an artifact from an identical prompt really swamp that?**

Yes, and there is a recorded case. In one hill-climb on an eval (an edit, re-run and repeat loop), the prompt being tuned built the artifact that was scored. Three builds from the same unchanged prompt spanned about 7 points. Rescore noise, the variation from scoring a fixed build again, was near ±1.4 on the train mean, which is the average over the cases read while iterating. Every edit in that climb had been compared with a single baseline build, so the loop could not distinguish any edit from the default. If your Claude-powered app generates what the eval scores, measure no-change rebuilds before round 1.